Before saving an edit to his OAuth app, the developer of a freight-quote calculator pauses. His connector is in the middle of an Anthropic review, which he requested so that shippers adding it in Claude would be offered an account on the spot. Is the edit safe right now?

It carries a risk. His request covers sign-up from your connector, the **Continue with Claude** dialog box in the Sign in with Claude beta. If the change starts a review of the app, the open connector review request is canceled, and the connector returns to **Test link only** or **Not approved**. He would then have to wait until the app's review ends and submit the connector request again. The cancellation applies when the change starts an app review, so an edit that can wait is better made once the connector request is no longer open. Beta behavior can change.